**My training slides quote "Clearing also deletes any comment that couldn't be loaded." Will staff always see those words?**

Not on every control. When a comment could not be loaded, the clear confirmation on the Security posture page in claude.ai normally adds that sentence. For an accepted risk on an automatic control or an information-only control, the sentence says "reason" where yours says "comment."

The refusal messages shift the same way on those accepted risks: "accepted risk" replaces "attestation," and "reason" replaces "comment." The sentence is left out entirely for an Accepted risk or Failed attestation on an automatic control whose note says it is not in effect because the control's check passes. Wording or language in claude.ai can also differ from any quotation.